**`codeSessionRetentionIncludeSshAndWsl` in Claude Desktop on 3P**

`codeSessionRetentionIncludeSshAndWsl` ("Delete idle SSH and WSL Code sessions") is a boolean key available since Claude Desktop 18.19841.0. When on, it permanently deletes SSH and WSL Code sessions that have been idle for the Code retention period plus 7 days, so `codeSessionRetentionDays` must be set. Sessions already past that point go at once. Files on the host or in WSL stay, including transcripts, but a conversation is lost if the host holds no transcript of it. The key may also end idle Claude Code on SSH hosts.